Verifying the signature on a workload's JWT requires the identity provider's public keys, so Anthropic must be told how to get them. If the provider serves `/.well-known/openid-configuration` at its issuer URL, the default mode, `discovery`, does the job. To name a JWKS endpoint directly, choose `explicit_url`. When the public internet cannot reach the issuer, as with a private Kubernetes cluster, upload the key set using `inline`. In Workload Identity Federation for the Claude API, this choice is the federation issuer's JWKS source.